A developer doesn't need authentication settings ready at the moment of registering an OAuth app for Linked billing (beta). The Claude Console can create the app first and take the client authentication and **API authentication** settings later, with the app's page warning about the next thing to configure until they are entered. To defer them, click **Skip for now** on each of the two screens in turn.